**Claude Code's five customization options**

Claude Code offers five customization options: skills, the CLAUDE.md file, subagents, hooks, and MCP servers. Each one solves a different problem. Skills supply task-specific expertise on demand, CLAUDE.md holds always-on instructions, subagents handle delegated work in isolated contexts, hooks fire on events, and MCP servers provide external tools and integrations. Picking an option that doesn't match the need can add unnecessary complexity or result in building the wrong thing.